An office manager at a veterinary clinic would like to automate part of her job but cannot program and does not know where to begin.

Austin Lau, a growth marketer at Anthropic, offered advice for non-technical people trying Claude Code in Anthropic's January 2026 article. He suggested thinking through the areas of work that are repetitive or could be automated, and then starting with "a very, very small and easy thing." His own first project was a calculator app, built to see how Claude worked. On the question of skills, he said: "You don't need to know how to code. All you need to know is how to explain your challenge and what you're trying to solve in a very clear, concise manner." For the office manager, that means picking one small recurring chore and describing it clearly.